Moderate risk, with or without encryption, is the right rating for credentials that MCP Inspector v2 writes to a file. The Inspector, a developer tool for Model Context Protocol servers, uses the OS keychain when one is available, and a keychain is the stronger option. Machines lacking one still need somewhere to put secrets, and that need is what the weaker file store, `secrets.json`, is there to meet.